**Choosing the parameter to fix in a research project**

Anthropic's bio-research plugin, in the knowledge-work-plugins repository on GitHub, contains a scientific-problem-selection skill. One of the skill's reference files, Parameter Fixation Strategy, treats a project as a set of parameters, meaning the choices that define it, such as the system studied, the question asked, the tool used and the application pursued. A fixed parameter must stay, and a floating one could change. Phase 5 of the reference helps a scientist decide which one to fix by posing four strategic questions.

The first asks what you can prototype quickly. It breaks into three prompts: which test article could be built rapidly, which experimental conditions enable an early go/no-go decision, and what gives the fastest feedback.

The second asks what the people around you are unusually good at. Lab expertise, core facility capabilities, collaborator strengths and your own unique skill combination all count here.

The third is personal: what do you enjoy so much that you don't think of it as work? The answer may be a system, a technique or a type of question.

The fourth concerns competitive advantage, for which the reference names four possible sources: unique resource access, a rare skill combination, proprietary data or reagents, and a first-mover opportunity.

After these questions, Phase 5 sets out four common strategic choices. A scientist can fix the system and let question and tool float, fix the question and let system and tool float, fix the tool and let system and question float, or fix the application and let system and tool float.